Diego, a developer supporting a hedge fund's analysts, is told that a margin on a generated company summary looks wrong. He wants to see the numbers behind it.

The summary is an Equity Research Tear Sheet from the S&P Global plugin's tear-sheet skill (repository anthropics/financial-services). That skill tells Claude to write query results immediately to intermediate files:

```
/tmp/tear-sheet/company-profile.txt
/tmp/tear-sheet/financials.csv
/tmp/tear-sheet/segments.csv
/tmp/tear-sheet/valuation.csv
/tmp/tear-sheet/consensus.csv
/tmp/tear-sheet/earnings.txt
/tmp/tear-sheet/peer-comps.csv
```

For a margin, `financials.csv` is the place to look, because it holds raw values. Multiples go in `valuation.csv` and estimates in `consensus.csv`. The `segments.csv` file is skipped if no segment data is returned, and `peer-comps.csv` comes from a query that runs only when the user provided comparable companies. Stock performance has no intermediate file; that data goes directly into the document.